**Application span, SDK span and API span in Claude API tracing**

The application span, the SDK span and the API span form three nested levels in OpenTelemetry tracing of Claude API calls. A span is a timed record of an operation. The application span is one you create in your own code, and it contains the SDK span, which in turn contains the API span. To get this structure with the Anthropic Java SDK, call the SDK from inside one of your own spans.